**Q: Is it true the not-legal-advice wording has to be inside the estate brief file itself, not just said in chat?**

That's correct. The estate-and-tax-brief skill in Anthropic's Claude for Financial Advisors plugin requires a short standing note near the top of the brief, in plain English rather than legalese. It says the brief is a summary prepared to support the advisor's review, flags items to discuss with the household's estate attorney, and is not legal advice or a legal review of the plan. The reason is that other people may read the file without the surrounding conversation. The skill also treats estate, beneficiary and meeting-note data as confidential, so the brief carries what the review needs and nothing more.